**Refusing unparsed requests on `/mcp`**

A 415 response is what the example Express server for lazy authentication sends when a request arrives at its MCP handler with no parsed body:

```ts
if (req.body === undefined) {
  res.sendStatus(415);
  return;
}
```

The reason is that the gate, which answers Claude's unauthenticated calls to protected tools with a `401`, works by inspecting `req.body`. A TypeScript server built this way turns away whatever wasn't parsed, and it needs the parser to run before the handler on `/mcp`. That parser is `express.json()`.